**Q: Our team splits traffic between AWS and Google Cloud. Is fallback credit the same everywhere, or are there platform quirks?**

Fallback credit, which discounts a retry of a refused Claude request on another model, is in beta on all of these platforms:

- Claude API
- Claude Platform on AWS
- Amazon Bedrock
- Amazon Bedrock (bedrock-runtime)
- Claude Models on Google Cloud (Anthropic managed)
- Claude Models on Google Cloud (Google managed)
- Microsoft Foundry

The quirk concerns what the token is bound to. Amazon Bedrock, including bedrock-runtime, and Claude Models on Google Cloud (Google managed) have no workspaces, so there the fallback credit token is bound to your caller identity. The feature works only on the Messages API, and both requests must send the `fallback-credit-2026-07-01` beta.